# Design Note: What Claude Desktop Keeps, Hides, Encrypts and Imports

Four changes from late October 2026 affect what happens to stored data in Claude Desktop.

**Hiding is separate from deleting.** For third-party (3P) deployments, v4.4212.0 (2026-10-29) added `projectsEnabled`. A value of `false` takes projects out of view in Chat and Cowork. The projects remain, and they reappear once the setting is on again.

**A failed deletion stays visible.** Version v4.29.0 (2026-10-27) changed what Cowork does when it can't finish deleting a task or a Dispatch chat: the item is kept with an error, and the user can try again. Deleting a Dispatch chat also removes earlier copies of it on the same computer.

**Encrypted keys do not travel.** In 3P deployments, v4.4212.0 began encrypting provider API keys saved in Setup, on computers that have secure storage. Keys that were saved earlier get encrypted at the next launch. Versions below 4.29 cannot read the encrypted keys. The user must enter the key again after a rollback below 4.29, and also after the app's data moves to another computer or account.

**Notes can be imported into memory, under conditions.** Version v4.4212.0 added Cowork's notes to the import from Claude (third-party). Settings > Import shows the notes that Cowork kept there, provided that device management turned this on and no HIPAA restriction applies. It can then add the notes to the user's Claude memory, where memory import is available.